**Q: I heard caching for Claude's advisor tool only becomes worthwhile after a few consultations. True?**

True, by Anthropic's estimate. The advisor tool (beta) lets an executor model consult a higher-intelligence advisor model during a request, and advisor-side caching means caching the advisor's prefix. In its May 13, 2026 article "Best practices for computer and browser use with Claude", Anthropic says that on multi-call conversations this pays off after roughly three consults. Anthropic's computer use reference implementation defaults to 5-minute ephemeral caching for the advisor. The article lists advisor-side caching as one of the useful controls for the tool, next to `max_uses` and a conversation-wide cap in the harness.